Replies from a vineyard harvest-planning agent begin later and later as each session grows. The developer reaches Claude through Microsoft Foundry and has been deleting old turns by hand, assuming that any server-side remedy exists only on the Claude API.

Message threads address this slowdown, and Foundry has them. A thread keeps the conversation on the server for a short time, so later requests send only new messages and time to first token stays lower and steadier. On Microsoft Foundry and on Claude Models on Google Cloud (Anthropic managed), threads work through the Messages API in beta, with the same status and model support as on the Claude API and Claude Platform on AWS.

The developer adds the beta header `message-threads-2026-08-12` and sends `"thread": {"type": "create"}` with the full first request. Later turns omit `system` and `tools`:

```json
"thread": {"type": "continue", "previous_message_id": "<previous id>"}
```